Marisol runs a small event-planning business and keeps her work spread across a dozen web apps: email, a spreadsheet, a calendar, an invoicing tool. She uses Claude for drafting and wonders whether it can also do things inside those apps instead of only talking about them.

The Zapier connector, listed in the Claude marketplace at claude.com/marketplace/plugins/zapier-connector, is built for this. Its listing says it connects Claude to 10k+ apps. It covers three kinds of work. Marisol can take one-off actions from chat, such as asking for something to be done right now. She can build automations that run on their own. And she can manage her app connections in one place. To start, she opens the listing and chooses Add to Claude.